High-school debaters practice against an app that judges their arguments. Its developer, migrating from Claude Opus 4.8 to Claude Fable 5.2, has two ideas: let students read how the judge reasoned, and pull a numeric score out of that reasoning for the leaderboard.

The first idea has a direct setting. With `thinking.display` set to `"summarized"` in the Messages API request, Claude Fable 5.2 returns readable summaries of its thinking. The app can pick out the `thinking` blocks by `type` and render the non-empty ones beside the verdict.

The second idea should be dropped. Any code that parses the `thinking` field should treat it as display text only, so the leaderboard shouldn't depend on what appears there. The developer can instead ask for the score in the answer itself and read it from the `text` blocks.